A mobile developer logs every Claude Code settings edit and is puzzled by the results. She chose **Yes, and don't ask again** at a permission prompt, the rule was saved, and her log stayed silent. The next day, with two terminals open, the same action did produce a line.

Her logger is a `ConfigChange` hook, which Claude Code runs when a configuration file changes during a session, and it is behaving as designed. Rules and settings saved through **Yes, and don't ask again**, `/permissions`, or `/model` take effect in the session that saved them without running `ConfigChange` hooks. When another open session loads the same file, the hooks run in that other session. Her second terminal therefore wrote the entry. A log built on this event will miss such saves unless another session loading that file is open.